ory-e2b-sandbox is a skill in the Ory Agent Plugin for Claude Code. It scaffolds a sandbox template for E2B (e2b.dev) that boots with `@ory/claude-code` preinstalled. The purpose is that every Claude, Codex, Gemini, OpenClaw or OpenCode session running inside that sandbox is gated by Ory auth.